The MCP Registry Working Group does not rank Model Context Protocol (MCP) server implementations, and it does not choose between them for anyone. Its charter lists ranking or choosing on behalf of MCP clients or end users as out of scope. The group maintains the official MCP Registry so that clients and users can discover and evaluate servers, but picking one implementation over another is not part of its role.